**Q: Offboarding a Claude Code user under the Enterprise Admin Console. What do I revoke for each sign-in method, and is the cutoff instant?**

Remove their access to your provider or gateway, and also take the action for their method:

| Sign-in method | Action |
|---|---|
| Gateway or Amazon Bedrock proxy, through an identity provider | Revoke sessions at the identity provider |
| In-app Workforce Identity | Revoke sessions at your identity provider |
| In-app Google | Remove their Google account's access to your project |
| In-app Entra ID | Revoke sessions in Microsoft Entra ID |

The cutoff isn't always immediate. With a gateway, an Amazon Bedrock proxy, or in-app Workforce Identity or Entra ID sign-in, a token that Claude Code already holds can stay in use until it expires.